Security posture being off is a matter of access, not deletion. When the feature in claude.ai is turned off, or is not available to an organization, Anthropic keeps each attestation (the record of how the organization stands on a security control), including its fields and its written comment. For as long as that state lasts, nobody can see attestations or comments on the Security posture page, and nobody can clear them there.